**Q: If Claude Tag tries to call some host I never configured, does the request just go out without credentials? And why do git operations work without a domain entry?**

The request doesn't go out. Agent Proxy, the layer at the network boundary that injects Claude Tag's credentials, blocks any request that matches no credential, no domain entry, and nothing in the environment's network access.

Git is the exception you noticed: GitHub API requests and git operations go through a separate GitHub proxy, so that rule doesn't block them. One more limit applies in an Anthropic-hosted environment, where private IP ranges and cloud metadata endpoints remain blocked regardless of which credentials or domain entries you've set up.